Automated Follow-Up Emails is one of the Badger AI features that Badger Maps, a field sales platform, describes in its Badger Maps (Standard) listing in the Claude marketplace. Badger Maps says the feature reads a rep's meeting notes, then automatically drafts and sends personalized follow-up emails to every customer. The company's heading for it is "No deal goes cold. No follow-up gets missed," and it states that the rep does not need to lift a finger.